**Q: I'm looking through Anthropic's anthropics/knowledge-work-plugins repo on GitHub and found 03-optimization-function.md. What's it for?**

That file is "SKILL 3: Optimization Function Selection," a reference for the scientific-problem-selection skill in the bio-research plugin. Its full path is `bio-research/skills/scientific-problem-selection/references/03-optimization-function.md`. It helps scientists articulate how their project should be evaluated and define what success means for it.

It complements Skill 2 in the same series. Skill 2 focuses on a project's likelihood of success, which is treated as the X-axis. Skill 3 focuses on the project's impact if it succeeds, which is the Y-axis.